On his first week, a paralegal finds a mixed queue: a supplier's contract question, a sales manager asking for a confidentiality agreement, and an insurance matter. He needs to know what to type for each one.

The `/legal-response` command in Anthropic's Legal Productivity Plugin drafts replies from templates and takes an inquiry type as its argument. The common types are:

- `dsr` or `data-subject-request`: data subject access, deletion or correction requests
- `hold` or `discovery-hold`: litigation hold notices
- `vendor` or `vendor-question`: vendor legal questions
- `nda` or `nda-request`: NDA requests from business teams
- `privacy` or `privacy-inquiry`: privacy-related questions
- `subpoena`: subpoena or legal process responses
- `insurance`: insurance claim notifications
- `custom`: a custom template

For his queue, he would run `/legal-response vendor`, `/legal-response nda` and `/legal-response insurance`. Qualified legal professionals should review the drafts before they are sent.